Cache entries in Claude Managed Agents are not always confined to the session that wrote them. In Anthropic's October 7, 2026 run on Claude Haiku 5.5, the five attempts at each task ran side by side and read one another's prompt cache entries. That sharing lifted the caching factor (token cost without caching divided by token cost with it) to 1.9 on the token counts as recorded. Pricing every session by itself gave 1.7.